Whenever a support ticket is relabelled or escalated, a helpdesk product throws away the assistant's running conversation and starts a new one with fresh settings. The developer suspects that some of those settings can be changed in place.

Claude Managed Agents (beta) provides UpdateSession, `POST /v1/sessions/{session_id}`, for modifying an existing session. It can update:

- `metadata` and `title`, which cover the relabelling.
- `agent.tools` and `agent.mcp_servers`, as an override local to that session, which must be `idle`.
- `budget`, the session's cost cap. It can move up or down as long as the new value exceeds the consumed list cost, or be removed one-way with `null`. It can never be added after creation.

In Go the method is `client.Beta.Sessions.Update`. A raw HTTP request carries `anthropic-beta: managed-agents-2026-04-01`.